In an async tool loop on the Claude Messages API, a slow tool such as `run_tests` and a quick tool are both answered right away, with different kinds of result. For `run_tests`, the loop starts the tests and returns a running result (`status: "running"`). For a quick tool it returns a final result, even while the tests are still running. Late results, meaning outcomes of earlier running calls that are now ready, go in the same message as those answers.